**Q: Hi all, beginner question. I saw a Python snippet with `aws_region` for Claude in Amazon Bedrock. How would I write the same thing in TypeScript?**

In TypeScript the option is spelled `awsRegion`, and the client is `AnthropicBedrockMantle` from the `@anthropic-ai/bedrock-sdk` package. Install it with `npm install @anthropic-ai/bedrock-sdk`. Inside the request, `max_tokens` keeps its underscore. You await `client.messages.create`, which calls the Messages API on Amazon Bedrock's `bedrock-mantle` endpoint, and then pick the text block out of `message.content`.

```typescript
import { AnthropicBedrockMantle } from "@anthropic-ai/bedrock-sdk";

const client = new AnthropicBedrockMantle({ awsRegion: "us-east-1" });

const message = await client.messages.create({
  model: "anthropic.claude-opus-5-5",
  max_tokens: 1024,
  messages: [{ role: "user", content: "Suggest a name for a bakery." }]
});

const textBlock = message.content.find((block) => block.type === "text");
if (textBlock) {
  console.log(textBlock.text);
}
```